`lib/managed-agents/reducer.ts` is the file in the assistant-ui × Claude Managed Agents quickstart (`managed-agents/assistant-ui` in anthropics/claude-quickstarts) that connects the backend to the chat interface. Each conversation in the app is one Managed Agents session with its own event log. The reducer folds that log into the messages that assistant-ui, the app's frontend library, renders in the thread.